A trainee advisor asks two questions while preparing an estate meeting: can he get a tax look-back on the family's trust document, and will the brief suggest ways to lower next year's bill?

Under the estate-and-tax-brief skill in Anthropic's Claude for Financial Advisors plugin, the answer to both is no. The look-back report, which summarizes a filed year's actual figures, covers filed tax returns only. It does not exist for a trust, a will or any other estate document, so the skill tells Claude not to ask for one against those. The tax section also has a narrow job. It is context the advisor brings into the estate conversation, showing what the household's tax picture actually looked like, and it is not a tax plan or a recommendation. Tax strategy is out of scope for the skill.